**Q: I have `cache_control` breakpoints in my messages. Doesn't that cache the advisor's input as well?**

Those breakpoints belong to executor-side caching, an independent layer. The advisor tool (beta, header `advisor-tool-2026-03-01`) has a second layer for the advisor model's own transcript, and you enable it with `caching` on the tool definition. In Python:

```python
tools = [
    {
        "type": "advisor_20260301",
        "name": "advisor",
        "model": "claude-opus-5-6",
        "caching": {"type": "ephemeral", "ttl": "5m"},
    }
]
```

With that set, the advisor's transcript is cached across advisor calls within the same conversation. It breaks even at roughly three calls per conversation, and the setting should stay unchanged for the whole conversation.